**We never pass a whole HTTP client of our own, just a `Timeout`, some `Limits`, and a `MockTransport` in tests. Safe to skip the HTTP changes when upgrading the `anthropic` Python SDK to 1.x?**

You can't skip them. Smaller objects count as well, and passing the `httpx` versions is one of the breaking points between 0.x and 1.x. The SDK now runs on `httpx2`, the API-compatible fork of `httpx`, so each of these must be the `httpx2` class when it is handed to the SDK: `Timeout`, `Limits`, `HTTPTransport(...)`, `AsyncHTTPTransport` and `MockTransport`.

```python
import httpx2
from anthropic import Anthropic, DefaultHttpxClient

client = Anthropic(
    timeout=httpx2.Timeout(60.0, connect=5.0),
    http_client=DefaultHttpxClient(transport=httpx2.HTTPTransport(retries=1)),
)
```

Class names and arguments stay as they were. Bare numbers such as `timeout=30.0` need no change.